**Q: What did League's CEO predict about employees managing agents, and did the timing hold?**

Dan Galperin, CEO and Co-founder of the healthcare software company League, told the company conference in January that he expected everyone on the team to be a manager of agents by mid-year. He said it happened much sooner than that, around March.

His prediction followed what was released in December, which he called "a massive step function in the ability to agentically create and solve problems." In the same Anthropic customer Q&A, League's AVP of AI Transformation, Signy Roland, named December as the month Opus 4.5 came out and said League then realized it needed to have it.